A drone hobbyist app added "search when unsure" to its prompt, yet Claude Sonnet 5.5 still recites flight rules and registration fees from memory and writes model comparisons without looking anything up. The app provides a search tool, so the question is how to word the instruction.

This system prompt text covers both cases:

```text
Use the search tool to check specifics that may have changed since your training, such as what is allowed, required, or charged, even when you feel confident. For researched work such as a report or a comparison, gather current sources rather than writing from your training knowledge.
```

The first sentence asks for checks on changeable details regardless of the model's confidence. The second handles longer researched output. Any language discouraging tool use, such as "minimize tool calls," should be removed from the prompt beforehand.